Two fields side by side, both holding text, and only one compiles. A developer at a used-car marketplace is attaching an uploaded price list to an agent run and has wrapped both values in the same helper for consistency.

The struct is `anthropic.BetaManagedAgentsFileResourceParams`, which the Go SDK uses to describe a file mounted into a Managed Agents session. Its fields are written differently. `FileID` is a plain string, the ID returned by `client.Beta.Files.Upload`. `MountPath` is wrapped, as in `anthropic.String("/data.csv")`.

When the session is created with the beta method `client.Beta.Sessions.New`, a pointer to the struct fills the `OfFile` variant of an `anthropic.BetaSessionNewParamsResourceUnion`, and that union is an element of `Resources`:

```go
Resources: []anthropic.BetaSessionNewParamsResourceUnion{{
    OfFile: &anthropic.BetaManagedAgentsFileResourceParams{
        FileID:    file.ID,
        MountPath: anthropic.String("/data.csv"),
    },
}},
```

Removing the wrapper from `FileID` and leaving it on `MountPath` fixes the marketplace's build.